**I can't use `/install-github-app` for this repo. How do I set up the Claude Code GitHub Action by hand?**

Manual setup of the Claude Code GitHub Action, which runs Claude Code inside your repository's workflows, takes three steps, and you need admin access to the repository. First, install the Claude GitHub App from github.com/apps/claude on the repository. Second, add an authentication secret to the repository: either `ANTHROPIC_API_KEY` for a Claude API key or `CLAUDE_CODE_OAUTH_TOKEN` for a Claude subscription token. Third, copy a workflow file into the repository's `.github/workflows/` directory; `examples/claude.yml` from the `anthropics/claude-code-action` repository is ready to use. Once all three pieces are in place, confirm that it works by tagging `@claude` in a comment on an issue or pull request.